**Briefing: the data and test sets behind the Tamberwick Home example**

*Subject.* Anthropic's `single-agent-loop-kit` repository includes a practice system at `examples/support-desk`, a support agent in which a router hands requests to six subagents. The kit's first step is to measure: find the evals that already exist, fill the gaps and score the system as it is today. This briefing lists the evidence that the example supplies.

*Traces.* The file `traces/traces.jsonl` contains 200 production traces. They are synthetic, in keeping with the invented company. The file is laid out with one line for each subagent call.

*Backend.* Orders, shipments and device logs come from `app/backend.py`, which is held in memory and is deterministic. A run before a change and a run after it therefore see identical records.

*Main eval.* `evals/golden.jsonl` holds nineteen tasks that exercise the agent end to end. Grading looks at two things, the actions the agent took and what it said to the customer. Every task states who is signed in through its `customer` field.

*Older eval.* `evals/routing_accuracy.jsonl` is narrower. The only thing it checks is which subagent was chosen.

*How the pieces differ.* The traces record calls to subagents, the backend supplies fixed data for new runs, and the two eval files score behavior at different depths. The routing eval ends at the choice of subagent, while the golden eval follows each task through to the customer's answer.